`ReviewExpiryDays`, named `review_expiry_days` in Terraform, is the number of days after which Safety Case files and your team's responses expire in a customer-owned Amazon S3 bucket for Enterprise Frontier Safeguards (EFS), which is in beta. Expiry doesn't wait for a review to finish: a file expires even when its review isn't complete. For that reason, ask your Anthropic account team before setting a low number.